**Q: Numbers, please. What did adding an advisor to a Claude model cost and gain when Anthropic measured it?**

An advisor is a second model that the working Claude model consults during a task, and in Anthropic's tests it produced no saving. On a coding benchmark, the setup cost about 2.1 times as much as the model working alone and made about 1.4 extra calls per attempt. Quality results were thin: coding showed a small gain that may be chance, and chart reading got worse. If you test the advisor tool on your own tasks, note that some tokens appear only in `usage.iterations`, so sum over that list and price the `advisor_message` entries at the advisor model's rates.